**Hooks and mods that rewrite an action after review**

When the server checks actions for Claude Code's auto mode, timing matters for hooks and mods. If one of them modifies an action's input once the server's review is done, Claude Code can treat the action as having no verdict and deny it. To recognize this case in an interactive terminal or VS Code session connected directly to the Anthropic API, look in the denial for the phrase `a hook changed this call's input after auto mode reviewed it`.